Claude on Google Vertex AI is run by Google, and its current documented name is "Claude Models on Google Cloud (Google managed)". It belongs to Google Cloud's Agent Platform. A second product has an almost identical name, Claude Models on Google Cloud (Anthropic managed), but Anthropic operates that one, and the two are not interchangeable. The Vertex AI offering has endpoints, a request format and a feature set of its own, so a statement about one product can't be assumed to hold for the other.